The autonomy block, Anthropic's system prompt text that has Claude Fable 5.1 work without mid-task permission requests, ends with a safeguard for state-changing commands:

```text
Before running a command that changes system state (such as restarts, deletes, or config edits), check that the evidence actually supports that specific action. A signal that pattern-matches to a known failure may have a different cause.
```

The paragraph asks the model to confirm that its evidence justifies the particular command before executing it.